While reading traffic logs for her support agent, Leila notices the same request for tool definitions going to the helpdesk server again and again. Each time a definition drops out of the model's context and is needed later, her code asks the server for the whole list once more.

Her host uses progressive discovery, the Model Context Protocol (MCP) pattern of loading tool definitions into context only when required. One of its implementation guidelines is to cache tool definitions. After a definition has been fetched from a server, the host should memoize it on its own side. Re-injecting it later then needs no further `tools/list` round trip.

This host-side cache is separate from what the model currently has in context, so a definition can be cached while absent from the prompt. A cached list counts as stale once a `list_changed` notification arrives.